A developer working on a podcast-transcript search tool is tidying her laptop and finds unfamiliar JSON files left by `ant`, the Claude API's command-line tool. She wants to know which command created them and why each name appears in two folders.

Both come from `ant auth login`. The CLI stores every sign-in under a profile, a named entry that keeps an organization and workspace, and it saves credentials under `$ANTHROPIC_CONFIG_DIR`. Each sign-in writes the credentials to `credentials/<profile>.json`. The very first sign-in for a given profile creates a second file as well, `configs/<profile>.json`.

For example, suppose she runs this for a profile that doesn't exist yet:

```bash
ant auth login --profile work
```

The result is `credentials/work.json` and `configs/work.json`. A later sign-in under `work` writes to `credentials/work.json` again, while creating the `configs` file belongs to the first sign-in.